**Will Claude Code tell me if I botch a rule in `--allowedTools`?**

It warns you at startup about one kind of mistake. Claude Code 2.1.326 (November 16, 2026) added a startup warning that appears when a value has an entry that doesn't look like a complete rule. Three command-line flags are covered: `--allowedTools`, `--disallowedTools` and `--tools`. When the warning shows up, go back to the value you passed and check each entry for a missing piece. The check is about whether an entry looks complete, so you still need to confirm yourself that a well-formed rule names the tool you intended.